**After a computer action fails, do I drop the remaining calls?**

Claude API, `computer_toolset_20260801`. The second of four actions in a turn failed, so I stopped there. I planned to send back two results and ignore the others.

**Answer:** Send four. Stopping was correct for a batch action (several computer calls in one turn), but each skipped call still gets its own `tool_result`. Set `is_error` to `true` and use the halt text as content:

```json
{
  "type": "tool_result",
  "tool_use_id": "toolu_01Sb4g7TkY9wLu3pX6zM8eQc",
  "toolset_name": "computer",
  "content": "Not executed: an earlier computer action in this turn failed.",
  "is_error": true
}
```

Use each skipped block's own ID in `tool_use_id`. In your case, the first call gets its normal result, the second gets an error describing the failure, and the third and fourth get this halt text without being run.